**Q: Okay, so Claude has finished converting a subagent to a tool with Anthropic's single-agent-loop-kit and shown me the numbers. What exactly will it ask me, and what happens once I've answered?**

The check-in at the end of step 4 of the kit's skill ("Keep a subagent, called as a tool") asks one question under its Need part:

```text
Keep it and go on to <next item>? keep and go on / keep and stop / fix / revert
```

Here `<next item>` stands for the next entry on the worklist. You can keep the change and continue, keep it and stop there, ask for a fix, or revert. The person decides, and afterwards the item is ticked in `PLAN.md` with the numbers and the decision that was made.